Step 9.4, "Adjusted repair cost", of the fictional Acme Insurance manual in the desk_agent eval (Anthropic's claude-cookbooks) re-prices every estimate line against Appendix A, the manual's parts catalogue, and never accepts the shop's billed figures as is. A catalogue line whose Appendix A area is not among the areas the appraiser confirmed is treated as not loss-related and removed in full under exclusion EXCL-04. LH or RH in a part name does not change the area. Lines without a catalogue number have no area and are never removed on this ground. Each catalogue number is paid once per claim.